### With an allowlist in place, what can an attacker still do?

"Our shipping agent uses async tools on the Claude Messages API, so slow calls get a `status: "running"` result and finish later. The `ship_order` function only accepts addresses from a list we keep. I'd call injection a closed issue. Am I missing something?"

You've closed one part. Tool output can't get past the checks in your own code, so an address that's off your list stays rejected. Injected text in tool output can still change which approved step or listed value Claude uses, and when. It could steer Claude toward a different address that is on the list, for example. Treating tool output as untrusted, labeling third-party text with its origin and escaping its angle brackets lower that risk without removing it.